**Questions and answers: version drift in the Zoom plugin's React Native Video SDK guidance**

*Where does this guidance come from?*
It is the file `version-drift.md`, one of the React Native troubleshooting files in the Video SDK skill of the Zoom plugin. That plugin is partner-built and is published in Anthropic's knowledge-work-plugins GitHub repository, under `partner-built/zoom-plugin`.

*What does the guide warn about?*
Its warning is one sentence long: "React Native wrapper, native Video SDKs, and docs may drift independently." Drift here means that these three can fall out of step, each changing separately from the other two.

*Which checklist items concern names and types?*
Three of the five do. The first item is a comparison of the wrapper package version and its exported type signatures. The second is a fresh check of join config/property names and enum constants. The fourth is re-validation of the event types used in app listeners.

*Which items involve running the app?*
The third and the fifth. Item three calls for a re-test of the full lifecycle, and item five calls for smoke tests (short checks of basic behavior) to be run again on both iOS and Android.

*What counts as the full lifecycle?*
According to the Zoom plugin's guide, it has five stages in a fixed order: init comes first, then join, then media/helper calls, then leave, and cleanup last. A developer who tests only that the upgraded app initializes and joins has covered two of those five stages, with the media and helper calls, leave and cleanup still untested.